**A blended score hides which part moved**

If an eval of a Claude-powered app subtracted points for slow or expensive responses, a lower score could mean a worse answer, a longer wait or a higher bill, and the number alone would not say which. The quality grade should therefore stand by itself, with figures like latency, cost and output tokens captured for each case in columns of their own, no matter how quality is graded. These accompanying figures are known as side-channel metrics.